Anchored synthesis is how `/claude-api build-eval` generates eval inputs from a Claude app's codebase. The system prompt, tool descriptions, and any docs or tests are read to learn the flow. Before generating, the workflow collects three to five real examples from the developer plus a sentence on what makes a case hard in the domain, then produces variations of those examples. Inputs invented from the prompt alone come out simplistic, and steering them afterwards costs the developer more than writing cases would have.